**`chunk_summaries` in the final request of meta-summarization (Python)**

`chunk_summaries` is the list of per-chunk summaries that Anthropic's Python meta-summarization example hands to Claude for merging. The expression `"".join(chunk_summaries)` is written between `<chunked_summaries>` tags inside `final_summary_prompt`, and that prompt is the only user message of the request. A system prompt sets the role of a legal expert. The function ends by returning the text of the first block whose type is `"text"`. The `model` variable defaults to `claude-opus-5-6` (Claude Opus 5.6).

```python
response = client.messages.create(
    model=model,
    max_tokens=max_tokens,
    system="You are a legal expert that summarizes notes on one document.",
    messages=[
        {"role": "user", "content": final_summary_prompt},
    ],
)

return next(block.text for block in response.content if block.type == "text")
```